Two tabs are planned for a garden-center chain's internal viewer: one shows which add-ons and outside tools exist in Claude Enterprise today, and the other shows a history of who did what. The developer has to tell an administrator which permissions the key should carry.

One scope doesn't cover both tabs. A Compliance Access Key (`sk-ant-api01-...`) with `read:compliance_org_data` can call the read endpoints of the Admin API's Plugins API and Connectors API directly, as long as the Compliance API is on. That fills the first tab. The history tab reads the Activity Feed, which takes `read:compliance_activities` or `read:org_audit`.

So the developer asks for `read:compliance_org_data` plus one of the two feed scopes. Connector reads also need the header `anthropic-beta: ce-connectors-2026-09-16`; the Connectors API is in beta for Claude Enterprise and isn't available to organizations with HIPAA readiness enabled.